Kenji runs IT for a mid-sized video studio. An editor says a shared file changed while an AI agent was working, and Kenji wants a record of what the agent touched and whether someone signed off on it.

Claude Cowork emits OpenTelemetry events that answer this, provided OpenTelemetry has been set up. As Anthropic announced on April 9, 2026, the events cover tool and connector calls, files read or modified, skills used, and whether each AI-initiated action was approved manually or automatically. With them, Kenji can see that a file was modified and whether the action went through by a person's approval or automatically. OpenTelemetry is available on Team and Enterprise plans, and admins configure it from the admin console, so his studio needs one of those plans.